A Ruby app that writes gardening plans lists a backup model for requests that Claude refuses, with its own thinking setting:

```json
{"model": "claude-opus-5", "thinking": {"type": "adaptive"}}
```

The setting takes effect in nightly non-streaming jobs but appears to be ignored in the streaming chat.

That is how client-side fallback (beta) behaves in this SDK. On a streaming retry, `Anthropic::BetaRefusalFallbackMiddleware` takes just `model` and `speed` from a fallback entry. TypeScript, C# and Java share the limit, whereas Python, Go and PHP apply every field in the entry.

Because each retry starts from the original request, the Ruby developer should put `thinking: {"type": "adaptive"}` on the request itself. Other request settings have to suit the fallback model too: the middleware doesn't adjust them, so an unsupported effort level returns that model's 400 error.